So that a user answers company questions once across the claude-for-legal plugins, the answers are kept in one shared file, `~/.claude/plugins/config/claude-for-legal/company-profile.md`. When it is absent, Claude is to ask the questions, save them using the template `references/company-profile-template.md`, and tell the user that the other legal plugins will read the profile. When it is present, a one-line confirmation replaces the questions, provided the user confirms; saying "update" changes the profile. The `regulatory-legal` plugin handles this in its `cold-start-interview` skill, found in anthropics/claude-for-legal.